Seventeen AWS regions pair the global endpoint with a geography-level endpoint type for Messages API calls to Claude in Amazon Bedrock. From `eu-west-1`, `eu-west-2`, `eu-west-3`, `eu-south-1`, `eu-south-2`, `eu-north-1`, `eu-central-1`, or `eu-central-2`, the type is EU. Sydney (`ap-southeast-2`) and Melbourne (`ap-southeast-4`) have AU, while Tokyo (`ap-northeast-1`) and Osaka (`ap-northeast-3`) have JP. Canada (Central), `ca-central-1`, shares the US type with `us-west-1`, `us-west-2`, `us-east-1`, and `us-east-2`.